In a C#, TypeScript or Python project, one command adds the Anthropic SDK package that provides a client for Claude Models on Google Cloud (Google managed). A C# developer adds `Anthropic.Vertex` with `dotnet`, a TypeScript developer gets `@anthropic-ai/vertex-sdk` from `npm`, and a Python developer installs `anthropic[vertex]` using `pip`.

```bash
dotnet add package Anthropic.Vertex      # C#
npm install @anthropic-ai/vertex-sdk     # TypeScript
pip install -U "anthropic[vertex]"       # Python
```